Before running an audit of her game studio's context files for Claude Code, a tools programmer wants to know what the results will look like and how the points add up.

The claude-md-improver skill, part of the CLAUDE.md Management plugin in anthropics/claude-plugins-official, outputs a "CLAUDE.md Quality Report" before it makes any updates. The report opens with a summary:

```
### Summary
- Files found: X
- Average score: X/100
- Files needing update: X
```

A file-by-file assessment follows. Each CLAUDE.md file gets a score and grade, a per-criterion table, a list of issues and a list of recommended additions. In the table, commands/workflows and architecture clarity are each scored out of 20. Non-obvious patterns, conciseness, currency and actionability are each scored out of 15. The six maximums total 100, so she can trace a low score to the criteria that lost points.